# What Code Review can see and change in a GitHub repository

Code Review is the Claude feature, for organizations on Team and Enterprise plans, in which several agents review a GitHub pull request and report what they find. Its connection to a repository is the Claude GitHub App, which an Owner or Claude Ship admin of the Claude organization installs during setup.

**Location.** The work happens on Anthropic infrastructure, in a managed environment. Reviews don't run in self-hosted environments.

**Repository access.** Inside a review, the repository is read-only, and a review doesn't push commits. The permissions of the Claude GitHub App are a separate matter. The app holds a broader permission set than a review uses, and other Claude features share that set. An administrator who reads the app's permission request should therefore not take it as a description of what a single review does.

**Actions on the pull request.** A review does four things there:

- It posts comments, including inline findings on the affected lines.
- It posts the check run, named **Claude Code Review**.
- It resolves comment threads that it opened earlier.
- It can react with 👀 to a comment command, such as `@claude review`.

**Method.** The agents read the diff and the code that surrounds it. They don't build the project or run any of its code, so every finding comes from reading. A verification step checks candidate findings against the code and filters out false positives before anything is posted.

Code Review uses AI and may miss bugs, security vulnerabilities, or other issues. When a review reports nothing, that result doesn't show that the code is error-free or secure.